**Q: I've run reviews for years and care most about the ideas I bring to the table. What does the client-review skill in Anthropic's meeting-prep-agent plugin have Claude suggest?**

Its Proactive Recommendations step lists six kinds of suggestion, all based on the review: rebalancing trades if drift exceeds thresholds, tax-loss harvesting opportunities, cash deployment or withdrawal planning, Roth conversion opportunities if applicable, beneficiary updates or estate planning needs, and an insurance review covering life, disability and LTC (long-term care). These are drafts for you to check. The README of the anthropics/financial-services repository says its agents do not make investment recommendations or execute transactions, and that every output is staged for human sign-off.